A junior engineer at a language school has written the code for Zoom lessons inside the school's Mac app, but she placed the calls wherever they seemed to fit. She suspects the sequence is wrong.

The Zoom plugin's Meeting SDK macOS runbook, from the partner-built Claude plugin in `anthropics/knowledge-work-plugins`, sets out the lifecycle order for the Zoom Meeting SDK:

1. Initialize the SDK and register event handlers.
2. Authenticate the SDK session/token.
3. Join or start the meeting or webinar with role-appropriate credentials.
4. Handle in-meeting events and network/media state updates.

Handler registration belongs in the first step, alongside initialization, and authentication comes before any join or start. She reorders her code to match, and checks that the credentials used in step three fit each user's role.